**When Claude's reply ends by asking to view `/memories`**

A response that closes with a `tool_use` block named `memory` is a request your application has to fulfill. Read `command` from the block's `input` to choose the operation (`view`, for instance), run it against your storage, and answer with a `tool_result` block like the one below. Claude continues once the conversation is sent back. This exchange is the standard tool-use loop, and the Claude API memory tool follows it.

```json
{
  "type": "tool_result",
  "tool_use_id": "toolu_01C4D5E6F7G8H9I0J1K2L3M4",
  "content": "Here're the files and directories up to 2 levels deep in /memories, excluding hidden items and node_modules:\n4.0K\t/memories\n1.5K\t/memories/customer_service_guidelines.xml"
}
```